# Scheduled tasks after a move from a cloud provider to Claude Enterprise

An organization that ran Claude Desktop on a cloud provider such as Amazon Bedrock, a setup called Claude (third-party), can migrate its users to Claude Enterprise. After sign-in, some scheduled tasks may stop being purely local.

## Which tasks can move

Claude Desktop can move a user's scheduled tasks in the Claude tab to run in the cloud, inside the Claude Enterprise organization. The tasks must be switched on, and tasks that arrived through the migration count too. The user must be able to run tasks in the cloud, for example because **Chat and Cowork unified** is on for them. In an organization with the HIPAA configuration applied, Claude Desktop moves no tasks at all.

The move takes place in the background. Nobody asks the user beforehand, and the user learns of it by seeing the change in the app afterward.

## What is sent and what stays

The task's settings leave the computer, such as its name, prompt, model and schedule. So do the paths of the folders and files that the task uses. The files themselves are not part of the move, and a paused copy of the task remains on the computer.

## How a cloud run uses local files

Because the files stay where they were, every run reaches the task's folders through Claude Desktop on the user's computer, which must be open. Through that route a run can read files in those folders, change them, and run commands on them in the sandbox on that computer. When a run reads a file, the contents of that file go to Anthropic, even though the move itself sent only the path.